**Q: No option to create or upload a skill in my work Claude account. Bug?**

It may be an organization setting. On Team and Enterprise plans, an organization owner can turn off skill creation for users, so your organization may have User-created skills turned off. On Enterprise plans with custom roles there is a second possibility: your role may not include the Create skills capability.

Either way, you can still enable and use the skills your owner has provisioned, meaning the ones set up for users across the organization. If you need to create your own, contact your organization owner.